**My understanding is that closed matters in privacy-legal are kept rather than deleted, and that retention is up to us. Do I have that right?**

Yes. The matter-workspace skill of the privacy-legal plugin in Anthropic's claude-for-legal repository does not enforce retention. Closing a matter with `/privacy-legal:matter-workspace close <slug>` archives it and does not delete it: the matter's folder is moved from `matters/<slug>/` to `matters/_archived/<slug>/`, where it is readable but not active. The slug is the lowercase, hyphenated name that identifies the matter. Retention policy is out of the skill's scope, and enforcing retention appears in the skill's own list of things it does not do.